**The Claude Max plan: purpose and contents**

Claude Max is one of Anthropic's paid plans for individual consumers. It is built for a person who works with Claude often, across a variety of tasks, and who needs more usage than the Pro plan provides. An organization that wants to give Claude to a team is served by different products, the Team and Enterprise plans.

The defining feature of Max is capacity. Usage is measured over two periods, a five-hour window and a week, and in both of them Max supplies five times what Pro supplies. The higher limits mean fewer interruptions during deep or extended work. For a person whose needs exceed even that, Anthropic offers the Ultra plan.

Beyond capacity, a Max subscription carries benefits that shape the kind of work a subscriber can do:

- **Priority access.** Max subscribers are among the first to experience new models, features and products from Anthropic.
- **Claude Code.** Terminal-based coding workflows in Claude Code are covered by the same subscription, so one plan serves both coding and other work with Claude.
- **Longer, multi-step tasks.** A subscriber can hand over work such as a report, a spreadsheet or a presentation, and Claude continues with it in the background.

A freelance developer illustrates how these pieces combine. She codes in her terminal with Claude Code, asks Claude to assemble a client presentation while she turns to something else, and pays for a single Max subscription that includes both.